A backend engineer at a logistics firm has written the code that changes how much effort Claude applies in the middle of a long dispatch conversation, and during review a colleague asks which beta header goes with it. The feature is per-message effort on the Claude API, in which a system message with `output_config.effort` is placed inside `messages` to change effort for later turns while preserving the prompt cache. Its header is:

```
mid-conversation-output-config-2026-07-01
```

The value ends in the date 2026-07-01, although Anthropic's changelog entry announcing the beta is dated September 1, 2026. Two other betas announced that day, turn-scoped system messages and progress notes from thinking, have different headers, so this one is specific to per-message effort.